To learn why past spawn requests were sent for one session in a Claude Code self-hosted environment, look in the orchestrator logs and cover all replicas. Search on `session=` plus the session's `CLAUDE_RUNNER_SESSION_UUID`, not its `session_...` ID. The text after `reason=` is the value of `CLAUDE_RUNNER_SPAWN_REASON` (Claude Code v2.1.318 or later on the orchestrator), and `reason=-` shows it was unset. That field appears on `[runner:orchestrator] ok session=` lines, written when the `spawn-runner` hook exited 0, and on `[runner:orchestrator] nack session=` lines, which report a failed request to Anthropic. Self-hosted environments are a public beta for Team and Enterprise plans.